Users of a network administration assistant built on Claude Fable 5 report that a few questions come back with an empty or cut-off answer. The developer's code assumes every reply is complete and shows whatever text arrives.

Check the stop reason first. At its June 9, 2026 launch, Claude Fable 5 ran safety classifiers at two points: on the request, and during response generation. When a classifier declined a request, the Messages API returned:

```json
{"stop_reason": "refusal"}
```

The assistant should read `stop_reason` on each response and, when it equals `"refusal"`, tell the user that the request was declined instead of rendering the reply as a normal answer. Because the classifiers also ran while the response was being generated, the check matters even when some text has appeared. As for cost, a request refused before any output was generated was not billed.